**Q: A colleague told me that I have to start raw recording before I can get raw screen share frames from the Zoom Meeting SDK on Windows, even though all I want is the frames. Was she correct?**

She was, according to the share capture example in the partner-built Zoom plugin from Anthropic's knowledge-work-plugins repository. That example says raw recording is required for raw data access, so its first SDK call when starting a capture is `StartRawRecording()` on the `IMeetingRecordingController`. When the result is anything other than `SDKERR_SUCCESS`, the function prints the error and goes no further. Here `g_recordController` is the pointer obtained from `GetMeetingRecordingController()`:

```cpp
// Start raw recording first (required for raw data access)
SDKError err = g_recordController->StartRawRecording();
if (err != SDKERR_SUCCESS) {
    std::cerr << "Failed to start raw recording: " << err << std::endl;
    return;
}
```